`"adaptive"` and `"enabled"` both work as `thinking.type` in Claude API requests to Claude Opus 4.6 and Claude Sonnet 4.6. The first turns on adaptive thinking, whose depth comes from `output_config.effort`. The second, deprecated on these two models, turns on extended thinking with a fixed `budget_tokens` budget. An application on either model can adopt adaptive thinking and keep the budget as a fallback. Moving to a Claude 4.7 or later model ends that option, since `"enabled"` returns a 400 error there.